Sharing and publishing are two ways to pass along a Claude plugin you create, and both are available on Team and Enterprise plans. You can share the plugin with specific people, or you can publish it to your organization. A plugin shared with another member appears in that person's list of plugins and stays there for as long as you share it.